The README of the Code Modernization plugin for Claude Code describes the failure rates in its telemetry as "a floor, not a total." A machine where the shell cannot start the plugin's hooks at all, such as Windows without Git Bash, sends nothing, and the same holds for a machine that never starts a session with the plugin enabled. The README advises reading the rates next to install counts and Claude Code's own hook-failure events.